A corporate development manager notices that the starter list for cybersecurity holds only seven names, and he worries that a funding roundup built on it would miss most of the field. The S&P Global plugin's funding-digest skill, in the anthropics/financial-services repository, does not treat that list as complete. Its sector seed reference, `sector-seeds.md`, calls its seeds (the starter companies for each sector) starting points only.

Two steps are always required of Claude. It expands the seeds with `get_competitors_from_identifiers` and validates them with `get_info_from_identifiers`. The reference states that all its seeds have been validated against S&P Global's identifier system. If a seed still fails to resolve, Claude is to try the alias listed in parentheses before dropping it. Runway ML, for example, carries the alias "Runway AI, Inc."